Recorded demonstration is a step in the Cowork task that Claude starts after a user records a skill in Claude for Mac (Pro, Max, Ultra, and Team plans). Expanding it shows a set of screenshots from the session, which is what is saved from the recording. The video and audio aren't retained. Because the screenshots live in the Cowork task, deleting the task removes them.